Four jobs come with every plain Claude stream in Go: arranging for it to close, advancing through it, fetching each event, and learning whether it failed. The Claude API Go SDK assigns one method of the `client.Messages.NewStreaming` stream to each job.

```go
stream := client.Messages.NewStreaming(ctx, params)
defer stream.Close()
message := anthropic.Message{}
for stream.Next() {
    if err := message.Accumulate(stream.Current()); err != nil { log.Fatal(err) }
}
if err := stream.Err(); err != nil { log.Fatal(err) }
```

Closing is `Close()`, deferred right after creation. Advancing is `Next()` as the loop condition, fetching is `Current()`, and the failure check after the loop is `Err()`.